Someone who needs a freelancer for a project can look for one without leaving a conversation with Claude. The integration that serves this purpose is Fiverr's MCP, which appears in the Claude marketplace on claude.com. Its tagline reads "Find and hire freelancers", and the listing describes it as helping with finding and hiring for any project, directly from the conversation.